**Fastest way to get pre-switch files working again?**

*On call. A teammate moved our self-hosted Claude Managed Agents file storage off its directory this morning. Files uploaded before that now give `500`.*

Set the server's file store back to that earlier directory. The file store is the bucket or directory that holds file contents for the Files API, which is in preview on self-hosted servers. Files remain in the first store that held them, so the older ones are still in the directory, and they return a `500` error until you change back. Make sure nobody removes the directory in the meantime. Keep this morning's new store as well, because anything first stored there stays there. If it's a bucket, the server can still read it while it has access.